**Q: We cut total response time on our Claude-powered app, but some users say it feels slower. How is that possible?**

There are two different waits, and speeding up one can slow down the other. Some users notice how long it takes for anything to appear (time to first token), while others notice how long the full answer takes (time to last token). The Claude Cookbook on latency optimization advises designing for perceived latency, the wait your users actually feel given your product's shape. In its November 2, 2026 eval, prefetching a lookup cut median task time on Opus 5.5 at low effort with fast mode by about half a second, but delayed the first token.